# Decision guide: three ways to bring files into a Cowork project

A Cowork project in Claude Desktop gives Claude folders and context for recurring work. Where your material lives, and how your organization has set up the app, decide how you add it.

| Material | How to add it | What the project gets | Conditions |
| - | - | - | - |
| Local files and folders | Drag them into the project | Files are copied into the project's first folder; folders are mounted as additional project folders | No connector needed |
| GitHub repository files | Add files on the project's page, choose **GitHub**, pick a repository, branch and files | Copies of the text files, on your computer | Own model provider, GitHub connector set up, project coordinator off |
| Google Drive items | **Context**, **+**, then **Add a Google Drive folder** or **Add a Google Drive file** | A link to each item, not a copy | Own model provider, Google Drive connector set up, project coordinator on |

"Own model provider" means the organization deploys Claude Desktop with its own model provider. The project coordinator is an option that such an organization can turn on, and it splits the two connector routes. Google Drive items require it, while turning it on leaves projects without **GitHub** and **Sync now**, the command that refreshes repository copies.

Choose dragging when the material is already on your computer. Anything that already sits inside one of the project's folders stays put and is neither copied nor mounted. Choose Google Drive for a project on your computer when a link suits you, since Claude opens those items with Google Drive; a Drive folder can also be added while creating the project. Check file sizes as well: Claude reads individual files up to 50 MB.